One GitHub connection covers both Claude Tag and Claude Code, so an organization using the two products doesn't link GitHub separately for each. The shared place for it is the Git providers page in Organization settings, `claude.ai/admin-settings/source-control`. An admin who starts in Claude Tag admin settings can also get there through **Claude's access**, **Claude's connectors**, **Add**, **GitHub**, a route offered until the Claude GitHub App has been installed.